**Q: When's the usual moment to build an eval for a Claude app?**

Typically it is right before you change something. An eval is a set of example inputs, a way to run your app on them, and a way to grade what comes back. Its usual job is to tell you whether a change helped.

Three common triggers for a Claude-powered application are migrating to a new model, rewriting a prompt, and adding a tool. Suppose you are about to give your agent a new lookup tool: with an eval in place, you can score the app before and after and compare. The `/claude-api build-eval` command in the `claude-api` skill is meant for this situation, and it aims for an eval that could support a deploy decision.